Quilters type their dimensions into a fabric calculator and expect a single number. The app runs on Claude Sonnet 5.6 through the Messages API and appends the shop's cutting rules as a `role: "system"` message straight after each question. Now and then the number is wrong.

That placement is valid for a mid-conversation system message, but it has a known effect on this model. On Claude Sonnet 5.6, when a question asks for only a calculation's result, a system message with instructions or reference text right after it can lead to a wrong answer. The fix is to put that text before the question, inside the same user message:

```json
{
  "role": "user",
  "content": "Fabric is 42 inches wide. Add 10% for waste.\n\nHow many inches of fabric for 36 six-inch squares? Number only."
}
```